**Support thread: WorkOS connection refuses tokens from Sign in with Claude**

**Developer:** We connected Sign in with Claude (beta) through a WorkOS OIDC connection. WorkOS rejects the ID token every time. Where do I start?

**Reply:** Look at the token's header first. It has two fields that matter for the signature: `alg`, the algorithm that signed the token, and `kid`, the key that signed it. Compare `alg` with the algorithm your connection expects.

**Developer:** The header says this, and our connection expects RS256.

```json
{ "alg": "ES256", "kid": "<key id>" }
```

**Reply:** That is the mismatch. There are three remedies, and you take the first that fits: set the library or service to ES256, switch the app to RS256, or verify the signature yourself. WorkOS has an ES256 option, so the first one applies. Open the OIDC connection's **Advanced settings** and set the WorkOS **ID token signing algorithm** to ES256.

**Developer:** The Claude Console has a field with the same name. Should I touch that too?

**Reply:** No. The WorkOS field decides what WorkOS will accept. The Claude Console field decides how Anthropic signs, and it is the only control that does. For a service that can verify ES256, changing the service is the preferred route.

**Developer:** We also have a Java service that uses Spring Security. Same approach?

**Reply:** Same approach, different mechanism. Configure a resolver that returns ES256 as the expected algorithm. Spring Security describes this under Advanced Configuration for OAuth 2.0 login.